**Q: What happens in the anthropics/commerce-agents merchant agent when my system can't do a certain kind of change? And can I later see who applied or threw out what?**

A change kind that a system does not support raises `ChangeNotApplicable`, defined in `merchant_agent/changes.py`. The executor relays it, and the tool stays registered.

For the history, applied and discarded changes stay queryable as the audit trail. Each one is stamped with the operator taken from `MerchantSessionContext.operator`. A production host derives that value from its authentication, so in production the name on each record reflects the authenticated operator.